# How to call an MCP tool from a Claude Code hook

An MCP tool hook makes Claude Code call a tool on one of your configured MCP servers whenever a hook event fires. These steps build one that scans each file after Claude writes or edits it.

1. **Set the type.** Use `"type": "mcp_tool"` in the handler.
2. **Name the server.** The required `server` field holds the name of a configured MCP server. If a plugin bundles the server, write the scoped name `plugin:<plugin-name>:<server-name>`, for instance `plugin:my-plugin:db`. The bare server key is not the right value there.
3. **Name the tool.** The required `tool` field is the tool to call on that server.
4. **Pass arguments.** The optional `input` field carries the tool's arguments. Its string values can contain `${path}` references, which Claude Code fills from the hook's JSON input, so `"${tool_input.file_path}"` becomes the path of the edited file.
5. **Choose failure behavior if needed.** The optional `onFailure` field takes `"continue"` or `"block"`. The common hook fields, such as `timeout`, are also accepted.

The finished hook calls `security_scan` on `my_server` after every Write or Edit tool call:

```json
{
  "hooks": {
    "PostToolUse": [
      {
        "matcher": "Write|Edit",
        "hooks": [
          {
            "type": "mcp_tool",
            "server": "my_server",
            "tool": "security_scan",
            "input": { "file_path": "${tool_input.file_path}" }
          }
        ]
      }
    ]
  }
}
```

One requirement falls on the server side. If the tool's answer should add context for Claude or block an action, the tool has to return a single text content item, and that item must contain a hook JSON output object with nothing else around it.